The `system.message` event is how Claude Managed Agents delivers a mid-conversation system message, an instruction with system authority introduced after a session has begun. It applies to the turn in which it is sent and to all later turns. The agent's own `system` field cannot change during a session. Managed Agents supports the feature on select models through the Claude API, Claude Models on Google Cloud (Anthropic managed), and Claude Platform on AWS.